**Does `max_uses` reset with every API request?**

*My agent loop sends several Messages API calls per user question. I assumed the web fetch tool's `max_uses` counter starts from zero on each call, yet Claude ran out early. Why?*

The limit covers a turn, and one turn can stretch over multiple requests. A request continues the current turn in two cases: it resumes after `pause_turn`, or its last message holds nothing but `tool_result` blocks. Fetches made by earlier requests in that turn are counted against `max_uses`. The exception is fetches Claude ran from code execution through dynamic filtering (the code-based trimming in `web_fetch_20260209` and later), which don't carry over. Separately, resuming with a resumption token under Resumable Messages (beta) applies the limit per request.